**Q: Does Anthropic's Marketing plugin suggest split tests for an email sequence, and how detailed are the suggestions?**

A/B test suggestions are one section of the output defined by the plugin's `email-sequence` skill. It tells Claude to recommend 2-3 A/B tests, drawing on subject lines, CTA (call to action) text, send time and email length. Along with the recommendations, Claude is to state what to test, how to split, and how to measure the winner. After presenting the sequence, Claude is also instructed to offer to draft the A/B test variants for the subject lines if you want them written out.